**Comparison: FERPA, COPPA and other sectoral regimes in policy-monitor**

Anthropic's claude-for-legal repository includes a privacy-legal plugin whose policy-monitor skill checks whether published privacy commitments still match a team's practice. The regimes in scope are recorded under `## Regulatory footprint` in the plugin's config. For a sectoral regime listed there, the website privacy policy cannot stand in for the separate notice that federally regulated practices require. The skill's sweep compares practice with both documents, and if no sectoral notice is configured it flags that absence.

| | FERPA | COPPA | VPPA / CPNI / DPPA / other sectoral |
|---|---|---|---|
| Who the entry describes | School or school service provider | Operator of a service directed to children under 13 | Not further specified |
| Compared against | Annual directory-information / rights notice | Direct notice to parents plus online notice | The regime's specific notice or consent regime |
| Citation | 34 C.F.R. § 99.37 | 16 C.F.R. § 312.4 | None given |

The flags differ by regime. Under FERPA, the sweep watches for new categories of disclosure to service providers under the school-official exception, new directory-information elements, and changes that implicate parental-consent flow-through. Under COPPA, it watches for new data categories collected from children, new third-party disclosures, and changes to the verifiable-parental-consent mechanic. Both lists include a parental-consent item, and COPPA is the one of the two that names a pair of notices.

The last column has a general rule in place of an itemized list. For VPPA, CPNI, DPPA and other sectoral regimes, the sweep flags processing activities that the regime restricts and that the configured notice doesn't reflect.